**Approvals under async tools: questions and answers**

These answers concern Claude Managed Agents (beta, header `managed-agents-2026-04-01`) in sessions with async tools, the setting that lets an agent carry on while tool calls are open.

**How does a client know that a call needs approval?**
The call's event carries `evaluated_permission` with the value `ask`. Three event types can have it: `agent.tool_use`, `agent.mcp_tool_use`, and `agent.custom_tool_use`. Java and PHP name the field `evaluatedPermission`; C# and Go name it `EvaluatedPermission`.

**What does the client send back?**
After reviewing the call, it sends a `user.tool_confirmation` event that carries the decision. It shouldn't stop reading the event stream while the review is in progress.

**Does a pending approval pause the agent?**
No. An approval holds one call. The rest of the agent's work goes on while that call waits on you, which matters if you were relying on the approval to hold back an action.

**Can a reviewer collect several calls and decide on them together?**
Avoid waiting for more calls. The server can withhold a call until others have been answered, so respond to each one on its own. The client also needs coverage for every call that can need confirmation and for every custom tool the agent has.

**Can users still talk to the agent while a call is open?**
Yes. The client can send a `user.message`, and the agent can reply with an `agent.message` before the open call's result arrives. The reply may also come in a different position, because other event orders are correct too, so don't build on that timing.